**Q: Who could use the Slack connector for Claude when it first launched, and what did setup involve?**

A: At its launch on October 1, 2025, the Slack connector, which lets Claude search a Slack workspace from the Claude apps, was available to Claude Team and Enterprise plan customers who had installed Claude in the Slack app. Anthropic described setup in two steps. Admins must first enable the connector for their organization, and only after that can users set it up in the "Connectors" tab of their Claude settings. Anthropic later announced, on January 26, 2026, that the connector was also available for Claude Pro and Max subscribers.